Jonas tracks what his team's Q&A skill can't answer in a spreadsheet that he forgets to update. Claude Cowork can produce the list weekly with a scheduled task, created by asking Claude or by opening Scheduled in the sidebar:

```
Set up a scheduled task for every Friday at 4pm: list the questions /ask-the-company couldn't confidently answer this week, group them by topic, and write them to Platform/ask-company/gaps-<week>.md with a suggested owner for each.
```

Here `/ask-the-company` is the skill that answers engineers' internal questions. Each run writes a gap report to the folder so the platform team can fill what is missing. One condition applies: for a scheduled task to use a folder on his computer, Jonas must keep that computer on and awake with the Claude desktop app open, so Claude can access the folder.